"Personal Finance" is the sidebar or side menu entry for Claude's account-linking beta, offered on Pro, Max and Ultra plans in the US only. If the entry is missing, check your plan, make sure you are using a personal account and not a Team or Enterprise one, and update the app. Location matters too: outside the US, or on a VPN that connects from another country, the entry doesn't appear until you're back, though your banks stay linked. The rollout is gradual, so it may not be on for your account yet.